Finance Toolkit, a Claude marketplace plugin, names data providers beyond Financial Modeling Prep, whose API key it requires for 30+ years of financial data. Yahoo Finance is the plugin's rate limit fallback, and that fallback is built in. Macro databases come from two other providers, OECD and GMDB, and the plugin accesses those databases independently.